**Planning a rollout across several teams. Which Claude products can run Agent Skills, and can I reuse what I learned on the API elsewhere?**

Agent Skills, which are packaged instructions and resources that Claude loads when relevant, are available across Claude's agent products. These include the Claude API, Claude Code, claude.ai and Claude Managed Agents.

The Claude API details for Skills also apply on the cloud platforms that offer them: Claude Platform on AWS, Claude Models on Google Cloud (Anthropic managed) and Microsoft Foundry. The exceptions concern sharing scope and per-platform availability, so check both for your platform. On Foundry, for example, Skills work only on deployments hosted on Anthropic, and the skill version download endpoint (`GET /v1/skills/{skill_id}/versions/{version}/content`) is not supported.